**Q: We cover a long list of stocks and earnings season gets crowded. My plan for the Earnings Reviewer managed agent is to start a separate session for each ticker from our own scheduler. Is that how it's meant to be run?**

Yes, that matches the guidance. The README for the Earnings Reviewer template in Anthropic's `anthropics/financial-services` repository says to fan out across a coverage list from your own orchestration layer, with one session per ticker. The fan-out is therefore your system's job. For the steering events, the instructions sent to direct the agent, the README points to the `steering-examples.json` file that ships with the template. The repository's cookbook index gives the event's form for this agent as `Process earnings: <ticker> <period>`, which names a single ticker and reporting period.